Mei, a content designer, notices that a colleague's brand search seems to know the company's name and which tools to look in. She asks where those preferences are stored.

For the Brand Voice plugin, which Tribe AI built for Claude Cowork, the settings live in this file:

```
.claude/brand-voice.local.md
```

The `/brand-voice:discover-brand` command, which searches connected platforms for brand materials, tells Claude to check that file as the first step of its workflow. The settings it looks for include the company name, the enabled platforms and the search depth. This check comes before Claude validates platform coverage or confirms scope with the user. Mei should not confuse this file with `.claude/brand-voice-guidelines.md`, which is where generated brand guidelines are saved once the user explicitly approves.